**Sending `X-Api-Key` from the Anthropic TypeScript SDK v1**

*TypeScript SDK v1, gateway wants `X-Api-Key`. Is adding that header to the client enough?*

Adding it is half of the fix. Version 1 of `@anthropic-ai/sdk` uses Claude API version `2026-10-21` and places `apiKey` in `Authorization: Bearer <key>`, so with only the extra header your key would be sent in both places. Set both entries in `defaultHeaders`:

```typescript
const client = new Anthropic({
  apiKey,
  defaultHeaders: { "X-Api-Key": apiKey, Authorization: null }
});
```

The first entry gives the gateway the header it reads. The second, `Authorization: null`, keeps the key out of `Authorization`.